Aisha is a university student on a free Claude account. She wants a separate space with its own guidance for each of her seven courses, and she assumed this would require paying.

Projects in Claude are available to every user, free accounts included, so Aisha can start using them now. Each project can carry project instructions, which give Claude the context and requirements for that project and apply only to chats inside it.

The limit to know about is on quantity: a free user can create at most five projects. With seven courses, Aisha cannot give each one its own project on a free account, so she needs to choose which five to set up, or group related courses together.